A one-click action file in Anthropic's email-agent demo needs types for three things: its metadata with parameter schema, the runtime object that carries all capabilities, and the value its handler returns. These are `ActionTemplate`, `ActionContext` and `ActionResult` respectively. According to the action-creator skill in the claude-agent-sdk-demos repository, all three come from "../types" in one type-only import, after which the handler signature uses two of them:

```typescript
import type { ActionTemplate, ActionContext, ActionResult } from "../types";

export async function handler(
  params: Record<string, any>,
  context: ActionContext
): Promise<ActionResult> { /* ... */ }
```